**Can someone decode this? It came from `prefix_diff.py` on two requests from one Claude API conversation.**

```
system[0] changed at char 78
messages[0] (user) content[0] (text) changed
messages[2] (user) content[1] (text) removed
```

Those are attribution lines. Each names one edit between the two requests, and each edit has one site in your harness code. The first says the system prompt changed, at character 78. The second says the text of the opening user message was altered. The third says a text content block was dropped from `messages[2]`. On models with preserved thinking, such as Claude Mythos 5.2 or Opus 5.5 and later, edits like these invalidate the thinking blocks that follow them, because a block's `signature` records the conversation that produced it.